Gwen runs operations for a small publisher on a Claude Team plan. She has kept the older layout and left remote code running switched off, and her editors have months of Cowork tasks on their laptops. She expects to stay that way.

That arrangement has an end date. On February 1, 2027, the separate chat and Cowork experience ends. Her organization moves to unified Claude, which combines the two, and Cloud code execution and file creation is on even if it was saved off. The date doesn't apply to organizations with zero data retention.

Before then, Gwen should ask each editor to type "/export" in every Cowork task on their computer that they want to keep. After the move, owners can still limit network access, connectors, scheduled tasks, and Computer access.